**Worked example: a tool-heavy workflow on Claude Sonnet 4.6, then Claude Sonnet 5**

A team runs a code-generation workflow with many tool calls on Claude Sonnet 4.6 through the Messages API. Its requests omit `output_config.effort`, the setting that controls token spending, and latency is higher than expected.

With no value, Claude Sonnet 4.6 runs at `high`, a level meant for complex reasoning where quality outranks speed or cost. The recommended level for most applications on this model is `medium`, including agentic coding and tool-heavy work. The team sets it in Python:

```python
import anthropic

client = anthropic.Anthropic()

response = client.messages.create(
    model="claude-sonnet-4-6",
    max_tokens=4096,
    messages=[{"role": "user", "content": "Write a function that parses a CSV row"}],
    output_config={"effort": "medium"},
)
```

Once tools are attached, the lower level is likely to be visible in two places: the calls and the text around them. Lower effort tends to fold operations into fewer calls, go straight to action and confirm briefly. Higher effort might call tools more often, state a plan beforehand, describe changes at length and write fuller code comments.

A separate high-volume chat feature could use `low` on Claude Sonnet 4.6, while `max` stays for tasks needing the highest capability with no token constraints.

Later the team moves to Claude Sonnet 5, whose default on the Claude API and Claude Code is also `high`. Its `medium` level is a cheaper step down that compares with Claude Sonnet 4.6 at `high`. For the hardest coding and agentic tasks it offers `xhigh`, with `low` for latency-sensitive chat and `max` for unconstrained spending.